Can a coding agent in Claude Managed Agents be told to always write tests by editing its current definition in place? It cannot, because each version of an agent is immutable. Changing the instructions yields a fresh version instead. In PHP (SDK 1.0.0+), the method that does this is `update` in the beta agents namespace, and its return value carries the result in `version`.

```php
$revised = $client->beta->agents->update(
    $agent->id,
    version: $agent->version,
    system: 'You are a helpful coding agent. Always write tests.',
);
$newVersion = $revised->version;
```